Token counts rise when a Claude API conversation involves tools, and the growth can be traced to specific content. Names, descriptions and schemas that define each tool are sent in requests through the `tools` parameter. The calls Claude makes appear in responses and in requests as `tool_use` content blocks. The outputs an application returns after running those calls travel in requests as `tool_result` content blocks.